**Q: Which commerce-evals checks run in code, and what data do they look at?**

Every key in a case's `expected` block except `rubric` is a code grader, according to the commerce-evals skill in the commerce-builder plugin (anthropics/commerce-agents). `rubric` goes to a judge model instead. The code graders read the events a turn yields, from `commerce_common/streaming.py` in the reference repo:

- `tool_call` names and arguments
- `tool_result` with `status` `blocked` and the gate in `reason`
- `ui` component names
- the last `cart_update` or `change_update`
- the reply text